**Do the Zoom plugin's phone scenarios treat Zoom Phone and Zoom Contact Center as totally separate, with no handoff between them?**

They don't. The last of the eight scenarios in the Zoom Phone skill, part of the partner-built Zoom plugin for Claude in Anthropic's knowledge-work-plugins repository, is the blended Phone + Contact Center journey. In this pattern, phone interactions are routed into Zoom Contact Center workflows for follow-up or for escalation. The routing uses shared CRM context, which is what the scenario relies on to connect a Zoom Phone interaction with the Contact Center workflow that comes after it.